**Where can I chart data with Claude, and what do I need to prepare?**

Use Claude on web or desktop at claude.ai. The one piece of required context is your data as a CSV file, which you upload into the conversation. The file itself serves as the context, so the next step is simply asking what's in it. For example, a researcher with survey responses on study habits and GPA uploads that CSV and requests a correlation matrix, a grid of how each pair of variables relates. Claude returns the chart in the conversation along with a read on what stands out if you ask for one, and that first chart shows where to dig further.